Invited to a team call, a newly hired analyst spots Claude among the attendees and asks his manager, "Is it recording our voices?"

What he is seeing is Claude Meetings, which Anthropic released in beta on November 12, 2026. When Claude joins a call, it appears as a participant and posts a notice in the call's chat, so people can see it is there. It saves three things: a transcript, a summary and screen descriptions. It does not save audio. His manager can therefore tell him that his words are kept as text in the transcript, along with descriptions of the screen, while the sound of the call isn't saved.